If the installed SDK has no constant for `claude-opus-5-6`, upgrade it to its latest release, which includes the constant for Claude Opus 5.6. Compare the major version numbers before and after the upgrade. An upgrade that crosses into a new major version brings a second task with it, namely migrating the application to API version `2026-10-21`.